**Q: We finished setting up our Claude for Government organization months ago. Now there's a little dot on the Settings menu in the admin portal. I assumed it was just announcing something new. Can I ignore it?**

Don't ignore it. In the Claude for Government organization admin portal, a notification dot on the **Settings** menu means a required readiness step is unfinished.

The normal pattern for an organization owner is to work through the Readiness page once, when the organization is first set up, and to come back whenever that dot appears. Open **Settings > Readiness** to see which step is outstanding. The page lists what the organization still needs before its members can use Claude, and the first unfinished required step tells you why it is blocked.